**Need a checklist for clearing the domain-restricted sharing error when linking a Google Cloud project with Anthropic. Who does what?**

A domain-restricted sharing policy limits IAM grants to your organization's members, so the linking command from Anthropic's Verification Portal can fail with "do not belong to a permitted customer" or "not in permitted organization". The work divides like this:

1. **Your Google Cloud organization admins** let the project grant a role to Anthropic's verifier service account. The command names that account.
2. **Your Anthropic account team** supplies the ID to allow, if your policy can allow only whole organizations.
3. **You** allow up to 15 minutes for the policy change to apply, then run the command again.